**Q: What S&P subscription do I need before the S&P Global Plugin will work, and how does the data get into Claude?**

The How to Use part of the plugin's README says the plugin and its skills need access to S&P Global data through one of two subscriptions: Capital IQ Pro or the S&P Global LLM-ready API. Note that the same README's individual entries for the three skills each list the LLM-ready API subscription as required. For the connection, the LLM-ready API can be integrated into Claude or other applications via its MCP server, MCP being the open standard that the skills are built on. The setup steps are at docs.kensho.com/llmreadyapi/mcp/third-party/claude.